A data team's agent gathers weather tables from public websites, runs shell commands to clean them, edits a report file, and calls the team's own function to publish it. The developer estimated costs from the web-browsing figures alone, and the estimate came out low.

The browsing figures describe only one tool. The browser use tool (`browser_toolset_20260801`) adds about 6,600 input tokens with its default members, plus tokens for the screenshots and text returned in results. Any other tool in the same request carries a separate token cost. That holds for Anthropic's bash tool, text editor tool, and computer use tool, and for tools the developer defines. In this agent, the bash tool, the text editor tool, and the custom publishing tool each belong in the estimate next to browser use. The response's `usage` field reports the exact count for the request as sent.